An engineering manager must justify which model will turn her team's internal material into searchable vectors for a Claude assistant. A colleague wrote "17% better" in the planning notes with no attribution, and she wants to know whose number it is.

The figure concerns `voyage-code-2`, an embedding model from Voyage AI. Embeddings are the vectors a retrieval system searches. According to the evaluation recorded in the Claude Cookbook's retrieval augmented generation (RAG) guide, published July 2, 2024, Voyage AI stated that `voyage-code-2` offers 17% better performance than alternatives and achieves state-of-the-art results on general-purpose corpora.

She should record the figure as Voyage AI's own claim, dated to July 2024. To try Voyage AI embeddings the way the guide does, her team runs `%pip install voyageai` in a notebook and obtains a Voyage AI API key.